**Decision guide: which key and which organization for listing Plugin installation settings**

The List Plugin Installation Settings endpoint, `GET /v1/organizations/plugins/{plugin_id}/installation_settings`, belongs to the Plugins API for Claude Enterprise organizations. It shows which members an organization-owned Plugin is for. The right credential depends on whose data is being read.

**Reading the key's own organization.** Three credentials qualify: an Admin API key scoped `read:plugins`, an Admin API key scoped `read:org_audit`, or a Compliance Access Key scoped `read:compliance_org_data`. Choose the last only if the Compliance API is enabled, as the scope is not accepted otherwise.

**Reading a child organization from a parent.** Pick a `read:org_audit` or `read:compliance_org_data` key that was created for all of the parent's linked organizations, and put the child's UUID or `org_`-prefixed ID in the `organization_id` query parameter. A `read:plugins` key cannot do this. Like every other key, it may pass only its own organization's ID, and a different organization yields a 404.

**Using a key that has no organization of its own.** Such a key has to send `organization_id` on every call.

**If the value is wrong.** Something that is neither a UUID nor an `org_` ID gives a 400. An organization outside the parent's children, or one lacking the Plugins API, gives a 404.

**Planning request volume.** The ceiling is 300 requests per minute, counted against the organization in which the key was created, or against the parent organization for a key with none of its own. All Plugins API `GET` and validation requests draw on that same allowance.